A developer who wants to see how Claude reached the label on a support ticket can get a summarized account without asking for reasoning in the prompt text. That account appears in the response's `thinking` blocks, when Claude thinks about the ticket. The Claude API request setting that enables it is adaptive thinking with summarized display:

```text
thinking: {"type": "adaptive", "display": "summarized"}
```